**Reporting a self-hosted runner's exit as a host drain**

Operators of Claude Code self-hosted runners who want a SIGTERM drain recorded by the server as a host drain can signal that with a file. Claude Code 2.1.271 (September 14, 2026) introduced the mechanism: the runner's exit was reported as a host drain whenever the chosen file was present at the drain. This was a telemetry-only feature. The file's location was given with `claude self-hosted-runner --drain-marker-file <path>`.